**Q: Does a self-hosted sandbox ship with the usual languages and databases, or am I starting from bare metal?**

It contains whatever your worker provides and nothing supplied by Anthropic. In Claude Managed Agents (beta), the preinstalled runtimes and packages are a cloud environment feature: there, each session gets a fresh Linux container with common languages, databases, and utilities already installed, plus any extra packages you choose.

With a self-hosted sandbox you give that up. The worker, the program that carries out the agent's bash and file tool calls on your machines, defines the software the agent can use. If you're switching from a cloud environment, list the tools your agent's commands depend on and make sure your worker provides each of them.